**Q: Can I jump ahead to the storage part of the Enterprise Frontier Safeguards setup and circle back to the terms later?**

No, take the steps in sequence. Several settings involved in preparing an organization to offer Enterprise Frontier Safeguards (EFS) to customers on Claude Platform can't be undone, and that is why the order is fixed. Accepting the EFS terms is the first step, well before any bucket is connected.

Two other rules apply to the whole procedure. An Organization Admin carries it out, and that admin works throughout in the organization that carries your customers' traffic. The preparation is done a single time, so confirm which organization you're in before each step.